**Q: Mid-task, Claude Code on my Mac popped up "Turn on computer use?" with three choices. I assumed they only affect the current project. What does each one do?**

Two of the three reach beyond the current project. Computer use lets Claude open apps, click, type, and see your screen from the Claude Code CLI, and the answers work like this:

- **Turn on** allows computer use in all your projects, except any where you've disabled it in `/mcp`. You then grant the macOS Accessibility and Screen Recording permissions.
- **Not now** leaves Claude Code free to ask again later.
- **Turn off** stops Claude Code from asking in any project until you enable computer use in `/mcp`.

If you pick **Turn off** and change your mind, run `/mcp`, select `computer-use`, and choose **Enable**.